A routing made for another revision of a part is superseded, so Claude should not tell an estimator that pricing will start from it. When a plant receives a new revision of a part it has already run, the drawing serves as the geometry and the line is classed `C2`, the drawing path; the old routing and actuals are history for `quote-build` rather than a model to adapt. Choosing a path means reading the package, builds nothing, and never involves relabelling a line falsely. Claude for Manufacturing's customer-inquiry-intake skill lays this down.